How does Claude hear about a download when it operates a browser through the Claude API's browser use tool (`browser_toolset_20260801`)? Your application reports the event in structured form, and the API converts it into text. Three values in the entry deserve caution, namely `url`, `path`, and `error`. They receive the same quoting and escaping as tab titles, yet they remain untrusted input once rendered. The place for these download entries is the `state_changes` field of the `browser_state` content block, next to the `tabs` inventory.